# How to find your way into the MCP community

Follow these steps to get oriented in the Model Context Protocol (MCP) project.

1. **Join the public chat.** MCP runs a public Discord server at https://discord.gg/modelcontextprotocol, where interest groups have open chats. Expect that you may not see everything, because the project may keep private channels for certain communications.

2. **Learn the two kinds of groups.** Collaboration in MCP is organized around Interest Groups and Working Groups. An Interest Group discusses openly in order to name and describe problems that MCP should address. A Working Group turns to concrete solutions and produces deliverables, for example implementations or Specification Enhancement Proposals (SEPs), which are proposals to change the specification.

3. **Find out who looks after what.** The GitHub repository `modelcontextprotocol/modelcontextprotocol` contains `MAINTAINERS.md`, which lists the current Working Groups and the current Maintainers, the people who drive components such as SDKs.

4. **Read how people advance.** If you want to take on a role, consult the Advancement Process in the MCP Contributor Ladder. For each role it spells out the nomination process, the sponsorship requirements, the review timeline and the inactivity criteria.

5. **Know the scope of a maintainer role.** An assignment to one area is not a fence. Both Maintainers and Core Maintainers, who direct the project as a whole, are encouraged to improve any part of MCP regardless of formal maintenance assignments.